`path_prefixes` lists the paths that get a Claude Tag Bundle credential, but it reveals nothing for a read-only credential, meaning one whose `read_only` field is `true`. The Claude Tag API (beta, Claude Enterprise organizations only) always returns `null` there. SDKs show this as `None` in Python and Rust, `nil` in Ruby and Go, and `Optional.empty()` in Java. The actual paths are visible in claude.ai.